Hard-coded in a subtitle-translation service is a list of Claude models that can supposedly skip the reasoning step. Someone typed it by hand months ago, and nobody trusts it now. The same team also wants its dashboard to show something while Claude works on a long film.

The list can be replaced with a lookup. Which Claude models can run without thinking is checkable through the Models API, and `https://platform.claude.com/docs/en/build-with-claude/thinking.md` explains how to perform that check.

The dashboard question is answered on that page as well. It states which models write progress updates, which the team should confirm for its own model before designing around them. It also describes the thinking display options, each with the beta header involved and its behavior when streaming. The team should read both parts for any display option that it plans to stream to the dashboard.